`safeguards-data/slab/` is the path to watch when you check an Enterprise Frontier Safeguards (EFS) setup on Claude Models on Google Cloud (Anthropic managed). It sits inside your organization's folder of the Google Cloud Storage bucket that you selected for the workspace. After you send test requests to the EFS workspace, look under this path for new objects, which are Sealed Safety Data. EFS is a beta feature.